In the history of Claude's text editor tool, `text_editor_20250124` is the version tied to March 13, 2025, the date on which standalone documentation for the tool was introduced. The text editor tool lets Claude view, create and edit files. This version was optimized for Claude Sonnet 3.7, yet it added no capabilities and removed none: what it could do was identical to the previous version, `text_editor_20241022`.